**Six Java calls that need both a new name and a new type**

Renaming alone doesn't finish the job for six getters when upgrading to Anthropic Java SDK v3 (Claude API version `2026-10-21`), because each result is also wrapped in an `Optional` now. Search the codebase for `getResponseValidation()`, `getTimeout()`, `getFollowRedirects()`, `getFallbackState()`, and `getOpenTelemetry()` on `RequestOptions`, and for `getResource()` on `FoundryBackend`. Their replacements drop the prefix: `responseValidation()`, `timeout()`, `followRedirects()`, `fallbackState()`, `openTelemetry()`, and `resource()`.

```java
Optional<String> resource = backend.resource();
```